Marta runs operations at a 60-person logistics firm. Her dispatchers each keep their own version of a quoting procedure for Claude, passed around in chat threads and slowly drifting apart. She wants one approved version that everybody gets.

Organization-wide skill management in Claude is built for this. A skill is a packaged workflow or capability that Claude can use, and provisioning one means an organization owner adds it centrally so that it reaches the whole organization. Marta can distribute approved workflows from one place, Organization settings > Plugins & skills.

Two conditions decide whether she can use it. Her company must be on a Claude Team or Enterprise plan, since those are the plans that offer organization-wide skill management, and provisioning is a job for an organization owner.